**Q: My agent on the Claude API needs a nudge that only applies to the very next turn, like "check the test output before continuing." How do I send that without messing up earlier thinking?**

On Claude models with preserved thinking, where each thinking block is checked against the conversation that came before it, send the nudge as a turn-scoped system message. Append it after the `tool_result` message it applies to:

```json
{"role": "system", "clear_at": "next_user_message", "content": "Check the test output before continuing."}
```

This is a beta feature, so the request needs `mid-conversation-system-clear-at-2026-08-21`. The message clears once the next user message arrives. Leave it in your stored history afterward, because removing it would count as an edit to an earlier turn. On Sonnet 5.5, don't send such a reminder after every tool result.